`AgentToolContext`, the SDK helper for tools in a Claude Managed Agents self-hosted sandbox, enforces `allowed_roots` and `read_only_roots` on the file tools alone. Those tools are `read`, `write`, `edit`, `glob` and `grep`. The `bash` tool is outside this guardrail, so the two lists do not limit which paths a shell command reads or modifies.